A team that wants no long-lived secret pasted between systems has an option when deploying Claude Platform's MCP tunnels, which are in research preview. It first needs a Workload Identity Federation rule scoped to `workspace:manage_tunnels`. The `setup` binary can then authenticate to the Tunnels API, retrieve the tunnel token, create the CA and server certificate locally, and register that CA with Anthropic. This way of provisioning is named programmatic access.